**Q: We use Claude Platform on AWS. Can I reuse the api.anthropic.com URL and bearer key to create a dream?**

Claude Platform on AWS has its own host and uses AWS SigV4 request signing. To create a dream (a beta asynchronous job that reorganizes a memory store from past sessions), call the regional URL:

```bash
curl https://aws-external-anthropic.$AWS_REGION.api.aws/v1/dreams \
    -H 'Content-Type: application/json' \
    -H 'anthropic-version: 2026-10-21' \
    -H 'anthropic-beta: dreaming-2026-04-21' \
    --aws-sigv4 "aws:amz:$AWS_REGION:aws-external-anthropic" \
    --user "$AWS_ACCESS_KEY_ID:$AWS_SECRET_ACCESS_KEY" \
    -H "x-amz-security-token: $AWS_SESSION_TOKEN" \
    -H "anthropic-workspace-id: $ANTHROPIC_AWS_WORKSPACE_ID" \
    -d '{
          "inputs": [
            {"type": "memory_store", "memory_store_id": "memstore_..."},
            {"type": "sessions", "session_ids": ["sesn_..."]}
          ],
          "model": "MODEL_ID"
        }'
```

The `--aws-sigv4` and `--user` options sign the request with your AWS credentials. The session token travels in `x-amz-security-token`, and the workspace ID in `anthropic-workspace-id`. Replace the placeholder IDs, and pick a model that the Dreams guide lists as supported.